Is the Flutter app really using Zoom's Video SDK with a custom session flow, or is it on the Meeting SDK? And do session events, rather than meeting semantics, drive its UI and state? These questions come before any others when preparing to debug a Zoom Video SDK Flutter integration. They make up the integration surface check, which opens the 5-minute preflight runbook in the partner-built Zoom plugin of anthropics/knowledge-work-plugins.